**My main model handles async tools fine, yet the request is rejected with "uses async tools, which that model does not support." Which model is it talking about?**

It means one of your fallback models. When a Claude Messages API request uses async tools (it includes the wait tool, a running result, or a late result), each model in the `fallbacks` list has to support them too. A single unsupported entry produces this 400 error, and the API returns it before calling Claude.

Check every entry in `fallbacks`. Drop each model that lacks async tool support, or swap in one that has it. If that empties the list, omit the `fallbacks` field from the request entirely.